The head of a platform team wants a debugging helper written during one AI coding session to still be useful next month and to another team. At present each session builds its own version and the copies pile up. She is looking for a company that changed this pattern.

Datadog built a framework called Temper for that purpose. The description of Datadog's Code with Claude session calls Temper "a constrained framework that produces secure, reusable tools that compound across sessions and teams." It presents this as the alternative to what had happened at Datadog: as sessions grew more ambitious, the tools they produced for verification, debugging and orchestration had sprawled into unmaintainable one-offs.

To learn how Datadog built it, she can watch the recording of the San Francisco session on Datadog's universal machine tool for Claude Code, in which Sesh Nalla, VP of Engineering, shares that account.